**Q: A teammate says `computer_20251124` is recent enough that Claude Sonnet 5.6 should take it, and that only really old computer use versions are blocked. True?**

Your teammate is mistaken. Claude Sonnet 5.6 supports computer use through the `computer_toolset_20260801` toolset, and every earlier tool version gets a 400 error, `computer_20251124` included. The impression may come from Amazon Bedrock, where Claude Sonnet 5.5 and Claude Haiku 5.5 accept `computer_20251124`. Bedrock code written that way for either model breaks when it targets Claude Sonnet 5.6.

Replace the tool with the toolset and remove the tool's beta header. The request and agent loop also need updating, because with the toolset Claude can send several actions in one turn, and any `fine-grained-tool-streaming-2025-05-14` beta header has to go, since it returns a 400 error with the toolset.